Payments-eng is a group in Pluto, the example organization Claude Academy uses to illustrate a Claude Enterprise rollout. The group waits for Claude Code until Pluto's visibility reporting is in place. The delay comes from Pluto's constraint, the second half of its rollout objective: no security escalation from Payments & Trust. Holding the Claude Code grant until the reporting exists keeps that constraint intact, while Engineering and Platform are granted Claude Code without this wait.